**Q: Once my Zoom chatbot is deployed to the cloud, Marketplace needs no changes, since I already set the endpoint during testing. True?**

That's mistaken. The chatbot setup example in the Zoom plugin (partner-built, in Anthropic's knowledge-work-plugins repository) says you must update the Bot Endpoint URL in Zoom Marketplace to the production URL. That setting is the address where Zoom sends your Team Chat bot's webhook events, and during local testing the example points it at an ngrok address such as `https://abc123.ngrok.io/webhook`.

The example lists two further deployment requirements: an HTTPS endpoint, which it marks as required for production, and a publicly accessible URL. You'll find the Bot Endpoint URL field under **Features** → **Team Chat Subscription** in your app.